Sessions started by a scheduled task's runs can disappear from a Claude Enterprise organization's Compliance API results, with no way to get them back through that API. One cause is that a user deleted the scheduled task. That action deletes the sessions its runs started, each of which was a single conversation with Claude.